The IP allowlist settings page runs a lockout check each time you save: it compares the address you're connecting from with the list, to make sure you aren't about to block yourself. The check stops there. Servers, teammates and whatever address you might use tomorrow aren't examined. This applies to IP allowlisting (beta) in the Claude Console for Claude Platform and in claude.ai for Claude Enterprise.